"What evidence would make you change your mind?" is a question that must be asked while high school science students argue with one another from specific quantitative evidence. Over 15 minutes they weigh competing explanations or models, and the teacher's role is to probe, not to direct. A debrief always covers how well the class argued and not only what it concluded, for instance whether claims were kept distinct from evidence and whose idea changed because of someone else's evidence. Anthropic's `k12-lesson-plan-creation` skill names this grades 9–12 phase Scientific Argumentation.